**P1 to P4 Compared: Priority Levels in the ticket-triage Skill**

The ticket-triage skill, part of the customer-support plugin in Anthropic's knowledge-work-plugins repository, gives Claude four priority levels. Each has criteria and an SLA expectation, meaning the response times that the support team aims to meet.

| Level | Criteria | Respond within | Afterward |
|---|---|---|---|
| P1 (Critical) | Production system down, data loss or corruption, security breach, all or most users affected | 1 hour | Continuous work until resolved or mitigated; updates every 1-2 hours |
| P2 (High) | Major feature broken, significant workflow blocked, many users affected, no workaround | 4 hours | Active investigation same day; updates every 4 hours |
| P3 (Medium) | Feature partially broken, workaround available, single user or small team affected | 1 business day | Resolution or update within 3 business days |
| P4 (Low) | Minor inconvenience, cosmetic issue, general question, feature request | 2 business days | Resolution at normal pace |

Usability helps separate the top two levels. At P1 the customer cannot use the product at all, data is being lost, corrupted or exposed, a security incident is in progress, or the issue is worsening or expanding in scope. At P2 a core workflow is broken while the product remains partially usable, and the other signs are multiple users or a key account affected, time-sensitive work blocked, and no reasonable workaround.

A workaround points toward P3, where the issue is inconvenient without blocking critical work and the customer is not escalating urgently. P4 holds cosmetic or UI issues that leave functionality intact, enhancement ideas, how-to inquiries, and issues with simple, documented solutions.